**Q: I assume I have to write "OpenSciEd" in my request for `k12-lesson-plan-creation` to treat me as an OpenSciEd teacher?**

No, the name is only one of several signals. The science reference of this skill, from Anthropic's anthropics/k12-teacher-skills repository, tells Claude to look for signs of the OpenSciEd (OSE) curriculum anywhere in the conversation, not just in the current prompt. Signals include the explicit name ("OpenSciEd" or "OSE"), OSE-specific terminology (anchoring phenomenon, driving question, consensus model, "figuring out"), or context that makes OSE use probable. If any are present, the teacher is treated as "OSE-confirmed". If they are absent, the teacher is treated as "not OSE-confirmed". That label determines which curriculum branch Claude applies before drafting the lesson.